Both Delete project and Delete file act on the project's own copy of a message attachment. In claude.ai's new projects experience, when a user attaches a file to a message in a project, the project holds a copy of its own. A Claude Enterprise organization that uses the Compliance API to delete the whole project, or only that copy, can still be left with the file the user originally uploaded.